A software developer planning an afternoon of conference videos wants to hear how a company that builds an AI coding agent checks whether that agent is any good. She would like a talk from someone who leads the work, with Anthropic's view alongside it.

One session from Anthropic's Code with Claude event in San Francisco fits. It is titled "Evaluating and improving Replit Agent at scale," and the speaker was Michele Catasta, President & Head of AI at Replit. Anthropic's Hannah Moran joined him. Catasta covered ViBench, a public vibe-coding benchmark, and the offline/online evaluation loop behind Replit Agent, while Moran addressed which evals (tests of a model's performance) help teams adopt new models.

The session's page on claude.com offers a "Watch recording" link, at https://claude.com/code-with-claude/session/sf-evaluating-and-improving-replit-agent-at-scale.